`--hook-concurrency <n>` and `--hook-timeout <sec>` control how the Claude Code self-hosted orchestrator (public beta, Team and Enterprise plans) runs its `spawn-runner` hook, which starts runners on demand. The concurrency flag, default `4`, caps both the hooks running in parallel and the spawn requests claimed per poll. The timeout flag, default `60`, terminates the hook's process tree after that many seconds. The timeout plus a 5-second kill grace must stay below `--expected-spawn-seconds`, and the orchestrator enforces this at startup.

```bash
claude self-hosted-runner orchestrator --hooks-dir ./hooks \
  --hook-concurrency 8 --hook-timeout 90
```